**Q: I'm away from my desk, controlling Claude Code on my laptop via Remote Control. Can I send it a photo of a whiteboard sketch, or a file I have on my phone?**

Both work. In a Remote Control session you can attach a photo or a file from the Claude app or from claude.ai/code, and adding a caption is optional. The two kinds of attachment are handled differently. A photo goes to Claude directly as part of your message, so Claude sees your whiteboard sketch. For any other file, Claude Code downloads it onto the machine running the session and hands it to Claude as an `@` file reference.